# Choosing a mix-up defense for an MCP client: `iss` or a `redirect_uri` per issuer

**The problem.** A Model Context Protocol (MCP) client may deal with many authorization servers, identity providers and intermediaries. In an OAuth mix-up attack, the client is led to link an authorization response to an authorization server that did not send it, which can expose tokens or raise an attacker's privileges. MCP proposal SEP-2468 (created 2026-03-25, Final) weighed the options below.

**Option 1: a unique `redirect_uri` for each issuer.** This is one of the two mitigations that OAuth specifications describe. Whether it is workable depends on how the client registers:

- With Client ID Metadata Documents (CIMD), the recommended registration approach, it cannot be done. The documents are static and cannot list every issuer.
- With Dynamic Client Registration (DCR), it is technically possible but operationally expensive. DCR's drawbacks in MCP deployments make it an undesirable foundation for a security property.

SEP-2468 rejected this option.

**Option 2: issuer binding fields specific to MCP.** The proposal rejected these too, preferring established OAuth and OpenID Connect mechanisms.

**Option 3: the RFC 9207 `iss` parameter.** This is the other OAuth mitigation: the authorization response carries the identifier of its issuer. It behaves the same under either registration approach. The `iss` value is already familiar from OpenID Connect and JWT-based token validation, so existing knowledge and tooling carry over, and deployments get security that is clear and auditable.

**Choice.** Use `iss`, which SEP-2468 recommends for MCP environments regardless of how the client registers. The proposal records the design as accepted; confirm present requirements in the current MCP specification.